**Can Claude think and call tools in the same request, or do I have to pick one?**

You can use both. The Claude API supports thinking alongside tool use, so a single Messages API request can carry a `thinking` parameter and a `tools` list. Thinking lets Claude reason about which tool to select and about how to process the results. In Python, with Claude Opus 5.6 and `weather_tool` as your tool definition:

```python
import anthropic

client = anthropic.Anthropic()
response = client.messages.create(
    model="claude-opus-5-6",
    max_tokens=16000,
    thinking={"type": "adaptive", "display": "summarized"},
    tools=[weather_tool],
    messages=[{"role": "user", "content": "What's the weather in Paris?"}],
)
```

Two limits apply. Manual extended thinking (`type: "enabled"`) restricts `tool_choice` to `auto` or `none`, and during tool use you must send the last assistant message's `thinking` blocks back to the API.